**How do I remove the Claude Code managed settings for one of our RBAC groups through the API?**

Send a `DELETE` request to `/v1/organizations/claude_code/managed_settings/rbac_groups/{rbac_group_id}`, putting the RBAC Group's ID in place of `{rbac_group_id}`. That endpoint belongs to the Claude Code Managed Settings API, which is in beta and open to Claude Enterprise organizations only. Authenticate with an organization-level Admin API key that has the `write:claude_code_managed_settings` scope, and include the header `anthropic-beta: ce-claude-code-managed-settings-2026-10-06` on the request. If your organization has not been enabled for this beta, the call returns `404`.